`content_block_delta` is the event that carries incremental content in the Claude API's raw Server-Sent Events stream, returned when streaming over HTTP without an SDK. For text, the event's `delta` object has type `text_delta` and a `text` field holding the new characters:

```
event: content_block_delta
data: {"type":"content_block_delta","index":0,"delta":{"type":"text_delta","text":"Hello"}}
```

This example adds "Hello" to the content block at index 0.